A language-school team wants its lesson-planning agent upgraded but kept on a short leash: it should use only the grammar helper the teachers have tested, invent no new helpers, and launch no background batches.

Moving a Claude Managed Agents (beta) agent from `coordinator` to `multiagent_20261001` switches on two abilities unless the update says otherwise. Left out, `workflows` defaults to enabled, letting the agent start workflow runs of many agents. So does `subagents.inline_agents`, letting it define subagents itself. Disable each in the same update:

```json
{
  "multiagent": {
    "type": "multiagent_20261001",
    "subagents": {
      "type": "enabled",
      "predefined_agents": [
        { "type": "agent", "id": "agent_01J8XkN5uT3vHpLqRfWdY2" }
      ],
      "inline_agents": { "type": "disabled" }
    },
    "workflows": { "type": "disabled" }
  }
}
```

The two switches are independent, so a team can turn off just one. An agent with an advisor must resend `advisor` here too.